**I've got the Zoom phone widget embedded on my page, but I'm not sure how my own JavaScript is supposed to reach it and send it a command. What does that look like?**

The Smart Embed postMessage Bridge Pattern, an example in the partner-built Zoom plugin in anthropics/knowledge-work-plugins, looks the iframe up by its ID and posts messages to the iframe's `contentWindow`. The selector is `#zoom-embeddable-phone-iframe`, and the second argument to `postMessage` is the target origin, stored in a constant named `ZOOM_ORIGIN`:

```javascript
const ZOOM_ORIGIN = 'https://applications.zoom.us';
const iframe = document.querySelector('#zoom-embeddable-phone-iframe');

function initSmartEmbed(config) {
  iframe?.contentWindow?.postMessage({
    type: 'zp-init-config',
    data: config,
  }, ZOOM_ORIGIN);
}
```

Both commands that the example sends to Zoom Phone Smart Embed, initialization and placing a call, follow this form: `iframe?.contentWindow?.postMessage(message, ZOOM_ORIGIN)`, where the message is an object with `type` and `data` fields.